**What are the exact steps to add an allowed email domain in Claude?**

*Owner on a Claude Team plan, no domain capture. Need to allow another domain. Steps?*

Owners of Claude Team or Enterprise organizations that aren't using domain capture add an allowed email domain like this:

1. Under Domains, click "Add or edit domains."
2. In the "Update organization email domains" modal that opens, enter the new domain.
3. Click the "+" button to add it.
4. Click "Save."

Both of the final clicks are part of the procedure: "+" adds the domain, and "Save" comes after it. The same modal is also where Owners remove domains, using the trash can icon to the right of each one.